Reviewing an internal cost sheet, plant controller Nadia notices a variance threshold she does not remember anyone setting. The shop never entered its machining details during setup, and she wants to know where the figure came from.

It came from a default in the quote-build skill of the Claude for Manufacturing plugin. When the Plant context, the plant's stored setup information, has no machining data, the skill has no plant setup or tool-change values and no cell map to draw on. It falls back to a variance threshold of 15% and prints it with the exact label "default threshold, not plant-set". The label tells Nadia that the 15% is the skill's own default and does not reflect any decision by her plant.